Getting Claude to default to Unreal Engine conventions such as UObject patterns, Slate UI and UHT reflection is handled by context injected into Claude Code, as described in a claude.com plugin listing. The injection comes from a SessionStart hook that automatically detects Unreal projects, including engine source trees. That hook ships as part of the Unreal Engine Skills plugin.